**Our host is dual-stack, with both IPv4 and IPv6 addresses. Which one will Inference hooks traffic from Anthropic arrive on?**

Expect it on IPv4. The host of an Inference hooks endpoint must have an IPv4 address, and Anthropic uses that address even when the host also has IPv6 addresses. A dual-stack AI security server therefore qualifies, provided it is actually serving on its IPv4 address.

Two forms of URL are refused outright: one whose host is `localhost`, and one whose host is an IPv6 address. You can't steer traffic onto IPv6 by typing an IPv6 address into the endpoint setting. Inference hooks are available only to Claude Enterprise organizations, where an administrator configures this URL.